A developer who wants a sidebar of past conversations in an agent app does not need to write a transcript parser or crawl `~/.claude/projects/` manually. The conversations already exist on disk, because each one run through the Claude Agent SDK is saved as a JSONL file. Loading and organizing those files is the job of the SDK's built-in session management functions, such as `list_sessions()`, which the Python package `claude-agent-sdk` has included since version 0.1.51.